**Why pre-configured SSH connections can go missing in Claude Desktop**

If all SSH connections defined in one Claude Code managed settings file or policy are absent and Claude Desktop says nothing about it, one invalid entry is enough to explain it: Claude Code drops the whole key while still applying the others, including `disableDesktopLocalSessions`. If just one connection from the Claude Desktop configuration is absent, Claude Desktop may have skipped that entry for a missing or invalid field, for instance a quoted `sshPort`, while retaining the rest. The key to check in either location is `sshConfigs`.